**Q: Isn't the general-purpose subagent always there in Claude Code? I'm seeing "subagent_type is required: the general-purpose agent is not available in this session."**

It isn't always available. This error means Claude called the Agent tool, which launches subagents, without a `subagent_type`, and the session has no general-purpose subagent to fall back on. Two setups cause that.

In the first, the environment variable `CLAUDE_AGENT_SDK_DISABLE_BUILTIN_AGENTS=1` is set in non-interactive mode, which removes every built-in subagent. In the second, the session's main-thread agent has a `tools: Agent(...)` allowlist that leaves out `general-purpose`.

The full message continues with `Available agents: ...`, listing the subagents the session does have. Check your environment variables and the main-thread agent's allowlist to see which setup applies.